Two chores bracket every memo that Fatima, a senior associate, writes with Claude. First she digs around for whatever colleagues already wrote on the question. Afterward she copies the chat reply into Word, fixes the headings and uploads the file.

In Claude Cowork, two connectors take over those chores. The iManage connector pulls prior memos on the same question from the matter workspace, so the answer builds on what her team already knows. The Microsoft 365 connector delivers the memo as a Word document in her house format and saves it to SharePoint, so there is no chat reply to reformat. Fatima adds each one separately by clicking Connect, since Claude needs a connector for each tool it should use. She keeps control of permissions and access.